**Approve endpoint vs. setting the limit myself: do they store different kinds of limits?**

*Experienced with admin APIs; wondering which to wire into our Claude Enterprise workflow.*

The stored limit is identical. In the Spend Limits API, `POST /v1/organizations/spend_limit_increase_requests/{id}/approve` writes the same per-user spend limit row that `POST /v1/organizations/spend_limits` writes.

What differs is the effect on the member's request for a higher limit. Setting a spend limit directly does not transition a `pending` request; it remains open. The approve endpoint is the way to resolve it. When your workflow is answering a request that a member filed, route it through approve. Both calls are `POST` endpoints and need the `write:spend_limits` scope on your Enterprise Admin API key.